**Can I put the runner's starting secret in the VM's user data?**

*That's how I usually bootstrap cloud instances. I'm launching on-demand VMs as self-hosted Claude Code runners, with the self-hosted Agent Proxy in front.*

No. For on-demand runner VMs, keep the secret that a runner starts with out of both the VM's user data and its instance metadata. Deliver it through your platform's secret delivery instead. The runner takes the secret as a file, and you give it the path with `--environment-secret-file`. A path in the arguments is fine, but the secret itself must never appear in a command's arguments, encoded or not.

Afterward, inspect the VM's user data and confirm that it doesn't contain a secret. The Agent Proxy is in public beta.